**Why doesn't `/list-agents` show my cloud session or the Claude Code session on my desktop PC?**

Check whether the session where you ran the command is connected to Remote Control. The `/list-agents` command in Claude Code shows the sessions Claude can reach, and it includes your cloud sessions and your Remote Control sessions on other machines only while the current session has that connection. Once they appear, the sessions on your other machines carry the label `Remote Control`. If one of them has lost its own Remote Control connection, Claude Code reports its status as `offline`.